**Proving that a pushed proxy setting took hold**

Dmitri pushed a fixed proxy address to bank branch laptops through managed configuration. Before closing the ticket, he wants evidence that Claude Desktop on 3P (third-party inference) uses it.

The evidence is in `main.log` in the app's logs directory. When a proxy key is pinned, startup writes a line like this:

```
[egress-proxy] pinned to fixed proxy at proxy.example.com:8080; OS proxy settings ignored
```

If the pinned key names a PAC (proxy auto-configuration) script, the line reads `pinned to PAC script at …` instead.

A second line shows the proxy handed to the agent, the Claude Code engine that runs sessions in the Claude and Code tabs:

```
Resolved system proxy for Code sessions: http://proxy.example.com:8080
```

That line is logged the first time and whenever the proxy changes, so Dmitri doesn't look for one per session.